**The `load_flag_conflict` code in the MCP Inspector CLI**

`load_flag_conflict` is the envelope `code` that the MCP Inspector CLI reports, with exit status `1`, when load-testing flags are combined wrongly. It occurs when `--load` is used with any method other than `tools/call`. It also occurs when `--load` appears with `--app-info`, `--output-format`, `--list-stored-auth` or `--print-handoff`. Any pair of `--load-*` flags that cannot be combined produces the same exit status and code.